Usage figures on the User profiles page of the Claude Console (**Requests**, **Tokens** and **Your spend**) refresh about once an hour, and a given request can take a few hours to show up. In Claude Platform OAuth linked billing (beta), an app owner shouldn't rely on these numbers to cut off a linked customer at an amount of the owner's choosing. Stopping usage at a set amount is the job of the customer's own spend caps.